The `github_repository` resource attaches a repository to a self-hosted Claude Managed Agents session. You add it when creating the session, supplying the repository's HTTPS URL and an access token. Despite its name, this resource type is the one to use for any Git host. The requests described in the Accessing GitHub guide for Managed Agents, token rotation included, also work against your self-hosted server.